python-dotenv is the package suggested for handling the API key in projects that use the Anthropic Python SDK. The key goes into a `.env` file under the name `ANTHROPIC_API_KEY`, which is also the environment variable that the SDK's client reads by default. The purpose of this arrangement is to avoid storing the key in source control.

```bash
ANTHROPIC_API_KEY="my-anthropic-api-key"
```